**Should Claude Cowork just refresh last year's process narrative?**

*My plan was to give Claude last year's SOX narrative and tell it to update that. Isn't it the fastest starting point?*

Start from the current state instead. In Claude Cowork, opening a controls-documentation prompt with a line like "Here's how this process actually runs" anchors the documentation in operational reality rather than in last year's narrative. The payoff is a risk and control matrix that matches what auditors will walk. The prior-year narrative still belongs in the folder Claude works from, because it helps supply your standard format, while your walkthrough notes describe how the process runs now.